People who use Claude and want legal help, whether for a business or for a personal matter, can find a connector in the Claude marketplace built around that need. It pairs AI-powered review of documents with guidance from attorneys, so the AI review and the attorney guidance come from a single offering. That connector is LegalZoom, which is presented as a source of attorney guidance and tools for both kinds of need.